Asking a plain-language question about a fleet of managed devices and then acting on the answer in that same place is the purpose of one entry in the Claude marketplace on claude.com. It works by bringing the user's Resolve environment into Claude, and it requires the user to hold a LogMeIn Resolve account. The entry is the LogMeIn Resolve connector.